**Can I set the workspace policy first and create the bucket and key afterward?**

*My plan was to lock down the Enterprise Frontier Safeguards policy today, requiring our own bucket and key, and have the infrastructure team register them next week. The order shouldn't matter, right?*

The order does matter. In Enterprise Frontier Safeguards (EFS, in beta on Claude Platform), add the bucket or register the customer-managed key before the policy for new workspaces requires it. If you require one that isn't there yet, nobody can create a workspace that keeps Sealed Safety Data, which is the prompts, responses and model reasoning encrypted in Anthropic's format.

Both resources are added on the Data retention page of the Claude Console with **Organization** selected. Keys are registered under **Encryption keys**, and workspaces can use a bucket once **Test setup** passes.